Tomasz has been asked to estimate how long it would take to write a client library for Zoom's app-management calls, and his first question is how many there are.

The Zoom plugin in Anthropic's `knowledge-work-plugins` repository has a coverage count in its reference file `marketplace-apps.md`. According to that file, the Zoom Marketplace API has 27 endpoint operations across 19 path templates, grouped under 3 tags. A tag is a label that groups operations. The App tag holds 23 operations, the Apps tag holds 1, and the Manifest tag holds 3.

Operations outnumber paths because one path can accept several HTTP methods. For instance, `/marketplace/apps` accepts both GET and POST. Tomasz should also keep App and Apps apart in his plan: they are separate tags, and Apps contains only `POST /zoomapp/deeplink`.